# Troubleshooting: `claude plugin eval` won't start

The `claude plugin eval` command in Claude Code tests a plugin against eval cases and needs v2.1.269 or later. Three messages can block it, and each has a different cause.

## "plugin eval is currently in early access"

**Cause:** the installed Claude Code build is older than the command's general availability.

**Fix:** update, then open a fresh session and run the command again.

```bash
claude update
```

## "plugin eval is currently unavailable"

**Cause:** Anthropic has turned the command off on the server side.

**Fix:** no change on your machine re-enables it. Run `claude update`, wait, and retry later in a fresh session.

The two messages look alike, so read the last words. "Early access" points at your build, while "unavailable" points at a server-side switch.

## "is not a trusted plugin directory, and this run cannot stop to ask you about it"

**Cause:** two conditions hold together. It is the first run against a directory that Claude Code doesn't trust yet, and Claude Code has no way to ask you. It can't ask when stdin or stdout isn't a terminal, or when you passed `--json`.

**Fix:** run the command once in a terminal, without `--json`, and answer the trust prompt:

```bash
claude plugin eval ./plugins/formatter
```

Alternatively, add `--trust-plugin`, but only if you trust both the plugin's code and its suite:

```bash
claude plugin eval ./plugins/formatter --trust-plugin
```